**How to run a browser task with the tool runner (Anthropic TypeScript SDK)**

This recipe lets `claude-sonnet-5-6` use the browser toolset, `browser_toolset_20260801`, through the beta tool runner, the helper that loops over model replies and executes tool calls for you.

1. Bring a driver and a URL policy. The SDK supplies neither one, only the abstract class `BetaAbstractBrowserToolset20260801` for your driver to extend. For a starting point, `anthropics/claude-quickstarts` on GitHub has an example driver for the Chrome DevTools Protocol.
2. Construct the driver with its options. Below, `MyBrowser` and `examplePolicy` are your own code, and `backend` is whatever reaches your browser.
3. Put the instance in `tools` and iterate over the runner.
4. Close the browser in `finally`.

```ts
import Anthropic from '@anthropic-ai/sdk';
import { MyBrowser, examplePolicy } from './my-browser';

const browser = new MyBrowser(backend, { urlPolicy: examplePolicy(['example.com', 'iana.org']) });
try {
  const runner = new Anthropic().beta.messages.toolRunner({
    model: 'claude-sonnet-5-6',
    max_tokens: 1024,
    tools: [browser],
    messages: [{ role: 'user', content: 'Open example.com and tell me the page heading.' }],
  });
  for await (const message of runner) console.log(message);
} finally {
  await browser.close();
}
```

The last step is yours because the runner never closes the browser. That behavior lets you hand the same instance to several runs and shut it down once the final run ends.

When one turn contains several browser actions, the runner executes them in sequence. The first action that fails or is refused ends the sequence, and the browser actions after it in that turn are not carried out. Tools in the same turn that are outside the browser toolset still run.